**Using Path prefixes on an authorization server connection**

*Can I use Path prefixes in Edit connection to give Claude an extra route that I forgot to put in Allowed API paths?*

No. For a Claude Tag authorization server connection, **Path prefixes** in the **Edit connection** dialog limit the connection to paths that start with one of the prefixes you list. When **Allowed API paths** are listed for the connection, a prefix can't allow any path outside them. If the allowed path is `/api`, a prefix of `/admin` won't open `/admin`. Also, `*` in a prefix matches only a literal `*`, so don't use it as a wildcard. Write the start of the path instead, such as `/api/reports`.